**Resuming a paged Compliance API read after rate limiting**

A rate-limited request delivers no data, which means a client paging through Claude Compliance API results has not moved forward. The page it asked for is still the next one to fetch. After the `retry-after` wait, it should resume from the position given by the most recent page that succeeded. In code terms, update the stored pagination cursor only after a successful page, and never advance it on a 429.